**Vaults versus a hard-coded token in Claude Managed Agents**

Vaults, the per-user credential containers of Claude Managed Agents, replace the practice of hard-coding a single token at session creation time. A hard-coded token works for a one-tenant setup. It falls apart the moment you have end users, because each of them needs a credential of their own, such as a personal GitHub token, and those credentials have to be kept isolated from each other.